**`Content: "hello"` won't compile**

Trying to put a plain string in a Claude Managed Agents user message with the Anthropic Go SDK. Where does the text actually belong?

**Answer.** `BetaManagedAgentsUserMessageEventParams.Content` is a slice, not a string. Each element is a `BetaManagedAgentsUserMessageEventParamsContentUnion`, and for text you set its `OfText` field to a pointer to an `anthropic.BetaManagedAgentsTextBlockParam`. The string lives in that block's `Text` field:

```go
msg := &anthropic.BetaManagedAgentsUserMessageEventParams{
    Content: []anthropic.BetaManagedAgentsUserMessageEventParamsContentUnion{{
        OfText: &anthropic.BetaManagedAgentsTextBlockParam{
            Text: "Summarize the repo README",
        },
    }},
}
```

Note the `&` before the text block. Place `msg` in the `OfUserMessage` field of a `BetaManagedAgentsEventParamsUnion` and deliver it with `client.Beta.Sessions.Events.Send`, opening the session's event stream beforehand so that you see the events that follow.